Stress test results in a client review prep document are ordered worst first and framed as hypothetical shocks to current holdings, never as a forecast. A closest-model comparison is likewise only the platform's nearest match and doesn't imply that the household's split is correct. Volatility and risk drivers, the remaining item, are placed within or outside the reference that the Data Note names. Any of the three can drop out on its own if its read is unavailable. They make up the portfolio analytics block of the `/pre-meeting` template in Anthropic's Claude for Financial Advisors plugin.